**Q: I saved my raw API token in a file for a bearer credential on Claude Code's self-hosted Agent Proxy. The proxy adds the `Bearer` prefix for me, right?**

It doesn't. When a credential on claude.ai uses a secret reference (`secret:<id>`, naming an entry in the proxy's secrets file), the proxy removes trailing newlines from the stored value and reads the rest exactly as stored. Each value therefore has to be in the format that its credential type needs.

For a bearer credential, that format is the whole header value with its prefix, such as `Bearer ` followed by the token:

```text
Bearer <token>
```

A newline at the end of the file is removed, but a missing prefix is not added. If a test request returns 401, the prefix is one of the things to check.